A person who wants to ask a database something in plain language needs that question translated into a structured SQL query first. Doing the translation well takes a grasp of context, the ability to interpret complex requests, and accurate SQL output. Anthropic's Claude Cookbook credits Claude with all three in a guide dated September 23, 2024, whose code runs on `claude-sonnet-5-5`. The natural language processing task of turning readable text queries into SQL is called Text to SQL.